**Two S3 deadlines, depending on platform**

After a permissions change blocked writes to its Amazon S3 bucket, a furniture retailer's platform team assumes Anthropic is parking the data somewhere and will backfill it later. The retailer's product-description writer uses Enterprise Frontier Safeguards (EFS, in beta), and the blocked data is Sealed Safety Data, meaning prompts, responses, and model reasoning encrypted in Anthropic's format.

Retries last only a limited time, and the data isn't rerouted to Anthropic-managed storage. Whatever hasn't reached the S3 bucket gets deleted:

- **Claude Platform:** about 72 hours after the request.
- **Any other platform:** as early as about a day after the request.

The clock starts at each request, so the oldest unwritten data goes first. The team should contact its Anthropic account team the moment it spots the failure and repair the bucket. Separately, Anthropic might refuse requests after a grace period of up to 24 hours.